The saas-msa-review skill in Anthropic's commercial-legal plugin works in two layers. It runs the standard playbook check from the team's config file and adds a SaaS-specific overlay on the terms that bite hardest in subscription deals. Claude is told to read this file first:

```
~/.claude/plugins/config/claude-for-legal/commercial-legal/CLAUDE.md
```

The general playbook for the matching side, sales or purchasing, applies fully and covers liability, indemnity, termination and governing law. For that reason the skill has Claude run all the standard checks from the vendor-agreement-review skill.